# Tone Settings Compared: LinkedIn Post and Internal Slack Message

The brand-voice-enforcement skill in Tribe AI's Brand Voice plugin annotates its before/after examples in two layers. Voice attributes are qualities such as Direct or Data-driven. Tone settings are levels, such as LOW, MEDIUM or HIGH, given to formality, energy and technical depth for a particular content type. Two of the examples, both written for a fictional B2B SaaS company, show how those levels differ by channel.

| Tone setting | LinkedIn post | Internal Slack message |
|---|---|---|
| Formality | LOW-MEDIUM | LOW |
| Energy | HIGH | MEDIUM |
| Technical depth | LOW | no level annotated |

**Formality.** The LinkedIn post has to be casual enough for the platform while staying professional enough for a B2B audience, which places it between low and medium. The Slack message sits at low, a level the annotation ties to contractions, short sentences and phrases like "tag me".

**Energy.** On LinkedIn, high energy comes from short sentences and a bold statistic at the opening. In Slack, medium energy means the message informs colleagues without becoming overly enthusiastic.

**Technical depth.** The LinkedIn post is kept low so that it focuses on outcomes and remains accessible to any reader.

The Slack example comes with a key principle that bears on its relaxed formality: internal communications can be less polished than content written for outside readers, but the brand's voice attributes still apply to them. A message to coworkers may therefore end with "Questions? Tag me." while still being held to attributes such as Direct and Data-driven.